The PubMed connector for Claude, which searches biomedical literature from PubMed, lists seven tools on its Claude marketplace page. In the order given, they are `search_articles`, `get_article_metadata`, `find_related_articles`, `lookup_article_by_citation`, `convert_article_ids`, `get_full_text_article` and `get_copyright_status`. Through the connector, Claude gains access to PubMed's biomedical citations and to the full-text archive of PubMed Central.